A nightly job for a newsletter platform calls the Claude API through the `ant` CLI and saves standard output to a log file. One morning the job has failed, yet the log shows no explanation.

The explanation went to a different stream. When the API returns an error, the `ant` CLI first prints the HTTP method, the URL, and the response status, and then prints the response body. All of that is written to stderr, the standard error stream, which the job was not saving. The opening line looks like this:

```text
GET "https://api.anthropic.com/v1/agents/agent_011CZZVDfwpymJkThABEftc3": 404 Not Found
```

The command also exits with code 1. The developer can capture stderr in the log to keep the details, and have the script check the exit code to detect that a call failed.